An admin on a Claude Enterprise plan wants only the data team to have a warehouse-query plugin. He left it open to the whole organization and marked several other groups as hidden, expecting the stricter setting to win. Staff who belong to overlapping groups still got it.

Group plugin access applies the most permissive value, because groups are meant to enable access for teams that need a tool, not to act as a security boundary. Group spend limits resolve differently: they apply the highest or lowest group value depending on the "When members have more than one limit" setting, previously called "Member limit from groups."

To hard-block the plugin, he reverses his approach in Organization settings > Plugins & skills. He sets its org-wide preference to "Not available" and grants access only to the data team's group.